A switch statement in a media conglomerate's cleanup worker handles project-delete refusals by error code, and one response keeps falling through to the default branch. It is a 403 from Claude's Compliance API with nothing in `error.details.error_code`, and its message begins:

```text
Your API key can delete this kind of
```

This case has to be recognized by its message. It can arise when deleting a project in the new projects experience or one of its files, and it means the key can delete only in its own organization, which does not hold the project. The developer adds a branch that resends the request with a key covering only the project's organization.

The branch should not assume the project survives. The same 403 can also come after an earlier call deleted the project, so the worker verifies separately whether it is gone.